**Q: tres-recon-gaps dashboard table: which columns, and what happens on a small screen?**

Each asset group in the dashboard of the tres-recon-gaps skill, part of the TRES Finance plugin for Claude Code, holds a table with 8 columns in this order:

1. Wallet
2. Platform
3. Fiat gap (USD)
4. Token gap
5. On-chain bal.
6. Calculated bal.
7. Pending txs
8. Actions

The table has a minimum width of 900px, which allows horizontal scroll on narrow viewports. Wallet and Platform are left-aligned, Pending txs is centered, and the remaining five columns are right-aligned. Actions, the last column, holds two copy-prompt buttons side by side.